Three needs in a Claude Code rollout are met by one component: letting developers use `/login` to sign in with the corporate identity provider (IdP), enforcing model access and managed settings per IdP group, and getting OpenTelemetry Protocol (OTLP) usage metrics into the organization's own observability stack. That component is Claude apps gateway, the self-hosted gateway from Anthropic included in the `claude` binary.